**`after_id` still works on `GET /v1/files` for me. I thought stable responses rejected it?**

*My requests send only this header:*

```
anthropic-beta: managed-agents-2026-04-01
```

Without any beta header, the Claude Files API does return a 400 error for `before_id` and `after_id`. Your header is the exception. A request carrying `managed-agents-2026-04-01` without `files-api-2025-04-14` gets the stable shapes plus one compatibility allowance on `GET /v1/files`: both old cursors are accepted, and the list response carries `has_more`, `first_id` and `last_id` next to `next_page`.

Two limits apply. You cannot combine `before_id` or `after_id` with `page` or `ids[]`. Later Managed Agents beta versions also receive the plain shape without the allowance, so switch your loop to `page` and `next_page` before moving to a newer version.